**A picture that won't draw in tmux**

Ingrid, a front-end developer, uses a Claude Code mod that displays a picture in her session. It draws properly when she starts Claude Code straight in her terminal and fails in a tmux pane. Her tmux config has only the two lines she added for Shift+Enter.

A mod's `Image` has its own needs inside tmux. It requires the `allow-passthrough` and `focus-events` lines in `~/.tmux.conf`:

```bash
set -g allow-passthrough on
set -g focus-events on
```

She runs `tmux source-file ~/.tmux.conf` to apply the lines to the running server. After that she detaches from tmux, attaches again, and restarts Claude Code.

These two lines are necessary but not the whole list, since the other requirements for drawing inside tmux apply to a mod's `Image` as well. She should also check her tmux version, because tmux older than 3.3 has no `allow-passthrough`.